**Q: I'm reading the results of `get_forecast` from the TypeScript MCP weather example. What's in there? Is the temperature text like "72°F", and which period comes first?**

The temperature is an integer, declared with `z.number().int()`, and its unit sits in a separate string field called `temperature_unit`. In the Model Context Protocol (MCP) weather server tutorial (TypeScript MCP SDK 2.0.0 or higher), the `get_forecast` output schema, which tells clients what data to expect, has numeric `latitude` and `longitude` plus a `periods` array ordered soonest first. Each period also carries `name`, `wind_speed`, `wind_direction` and `detailed_forecast` as strings.

```typescript
import * as z from "zod/v4";

const forecastOutputSchema = z.object({
  latitude: z.number().describe("Latitude the forecast is for"),
  longitude: z.number().describe("Longitude the forecast is for"),
  periods: z
    .array(
      z.object({
        name: z.string(),
        temperature: z.number().int(),
        temperature_unit: z.string(),
        wind_speed: z.string(),
        wind_direction: z.string(),
        detailed_forecast: z.string(),
      }),
    )
    .describe("The forecast periods, soonest first"),
});
```